`BetaWebhookSessionThreadCreatedEventData`, `BetaWebhookSessionThreadIdledEventData` and `BetaWebhookSessionThreadTerminatedEventData` are the three session thread event data types in the Claude API's beta webhooks. The first is for a thread being created, the second for a thread idling and the third for a thread terminating. They are defined separately from the session-level types such as `BetaWebhookSessionCreatedEventData` and `BetaWebhookSessionIdledEventData`.